Workload Authorization Grant (WAG), the OAuth-based open standard that gives each Claude Tag agent its own short-lived credential, is in public beta for Claude Tag as of Anthropic's December 8, 2026 announcement. Setup begins with the organization connecting its OAuth authorization server, which is done in Claude Tag under Admin settings > Claude Tag > Federated agent access.